**Controlling what gets installed and which build runs**

A platform team may want three assurances about Claude Code on engineers' machines. First, skills, agents, hooks and MCP servers should come only through the approved plugin marketplace, which `"disableSideloadFlags": true` together with `strictKnownMarketplaces` provides. Second, the tools available to the agent should be an allowlist the team owns, which is the job of `"allowManagedMcpServersOnly": true`. Third, a version older than the approved floor should not start, so the controls run on an assessed build; the example sets `"requiredMinimumVersion": "2.1.193"`. Anthropic's "The AI-native SDLC playbook" describes these effects in its regulated-enterprise managed settings example.